Create Bundle Credential is a beta endpoint of the Claude API that adds a credential to a Claude Tag Bundle. A credential here is a secret that the Bundle holds for an outside service. The request is a POST:

```
POST /v1/organizations/claude_tag/bundles/{bundle_id}/credentials
```

The route has one path parameter, `bundle_id`, a string that identifies the Bundle receiving the credential. Bundle identifiers start with `capp_`.